**`ant` CLI 2.0.0 behind a gateway**

*Upgraded `ant` to 2.0.0. My gateway reads `X-Api-Key` and now finds nothing. Bug?*

This is intended. Version 2.0.0 of Anthropic's `ant` CLI, which uses Claude API version `2026-10-21`, sends the key as a bearer token, both when it comes from `ANTHROPIC_API_KEY` and when you pipe it to `--api-key-stdin`. Run a command with `--debug` to confirm. The request log line changed like this:

```text
# Before
X-Api-Key: <REDACTED>

# After
Authorization: Bearer <REDACTED>
```

When `--base-url` or `ANTHROPIC_BASE_URL` routes `ant` through a proxy or gateway that looks in `X-Api-Key`, reconfigure that proxy or gateway to take the key from `Authorization`.